One application might link its Model Context Protocol (MCP) client to a locally running GitHub MCP server through standard input/output, while another links its client to a GitHub MCP server over WebSockets. Both arrangements are valid, since MCP does not bind the client and server to a single communication protocol and lets the setup determine the choice. The term for this property is transport agnostic.